**The signature check on a Claude Tag identity token**

The signature check confirms that Anthropic signed the identity token, the JWT that Claude Tag presents through Federated agent access. The verifier tests the token against a key from Anthropic's JSON Web Key Set (JWKS) at `https://identity.anthropic.com/agents/jwks.json` and accepts only the ES256 algorithm. A valid signature doesn't tie the token to your organization, because a single issuer serves every Claude Tag organization; the subject or `tenant` claim does that.